# Finding meeting times with Claude for Outlook

Claude for Outlook schedules by checking free/busy status for everyone whose calendar the user can see and proposing slots that respect working hours and existing holds. It then drafts the invite into Outlook's native appointment form, filling in attendees, subject, and agenda. The user reviews the invite and sends it, since the add-in never sends invites itself. An example prompt is "Find 30 minutes with Dana and the Fernwood team next week". General availability covers Pro, Max, Team, and Enterprise plans and third-party platforms, but not the Free plan.